# Timeline of a new deck under the `pptx` skill

This is the order of work when Claude generates a presentation with `pptxgenjs`, following Anthropic's `pptx` skill from anthropics/skills.

**Before writing code.** Nothing is installed. The skill states that `pptxgenjs`, `react-icons`, `react`, `react-dom` and `sharp` are already present in its sandbox, and `npm install` is for the case where a `require` fails.

**At the start of the script.** One `new pptxgen()` is created for the output file. An instance is never reused for a second file.

**While defining frames.** Each `defineSlideMaster()` call creates a layout, one `slideLayoutN.xml`, beneath a single master that cannot be altered. Claude is told to describe these to the user as layouts.

**While adding shapes.** Every `add*` call receives a freshly built options object. The library mutates such objects in place, converting values to EMU on first use, so a shared `shadow` object must not be passed twice. A shadow's `offset` stays at 0 or above, since a negative one corrupts the file; `angle: 270` with a positive offset casts it upward.

**While adding icons.** A `react-icons` icon is rendered to SVG with `ReactDOMServer.renderToStaticMarkup`, rasterized by `sharp` at 256px or more, and inserted with its required prefix:

```js
addImage({ data: "image/png;base64," + buf.toString("base64") })
```

**After `pres.writeFile()`.** For a structured deck, `await applyTheme("deck.pptx", THEME)` from `scripts/apply_theme.js` writes the theme's colors and XML-escaped name into the file. The CLI form is `node scripts/apply_theme.js deck.pptx theme.json`.

**When rendering to PDF.** The skill's wrapper is used, `scripts/office/soffice.py --headless --convert-to pdf deck.pptx`, because plain `soffice` hangs in that sandbox.